An owner might take a person out of a directory group in order to end their access to certain Claude models and spend limits, then find that the access remains in Claude for Government. That is expected: people who leave a mapped group, or whose group loses its mapping, stay on their tier until a different mapping or an owner changes it. If the tier has a seat limit, a reconciliation pass may also move them. This is how seat tier mappings on the Group mappings page behave after a departure or removal.